**Q: I set the tenant and client IDs for Claude Desktop on Microsoft Foundry but never picked a sign-in flow. Which one do users get, and why might Entra ID refuse it?**

They get the device-code flow, the default Entra ID sign-in flow for Claude Desktop on 3P (third-party) with Microsoft Foundry. It applies when `inferenceFoundryAuthFlow` is unset or set to `device-code`. The app shows a short verification code, which the user enters on the Microsoft sign-in page in the default browser.

This flow requires one setting on the Entra ID app registration: under **Authentication**, enable **Allow public client flows**. Entra ID rejects device-code sign-in without it, so check that setting if sign-in is refused.